Rafael installed Claude Code on his Fedora laptop through dnf a while ago. A teammate mentions a new capability, Rafael runs `claude --version`, and the number has not moved since the day he installed. He assumed the tool would refresh itself.

Nothing is broken. Claude Code installations from the apt, dnf, or apk repositories do not auto-update through Claude Code. New versions come through the operating system's normal upgrade workflow. On Fedora or RHEL, Rafael runs:

```bash
sudo dnf upgrade claude-code
```

A colleague on Debian or Ubuntu who installed with apt uses:

```bash
sudo apt update && sudo apt upgrade claude-code
```

On Alpine Linux with apk, the equivalent is:

```sh
apk update && apk upgrade claude-code
```

The version delivered depends on the repository's channel: `stable` is typically about one week old, while `latest` carries every release as it ships.